# Briefing memo: the hosting choice limits which Claude models can answer without thinking

**To:** platform architecture group
**Subject:** turning off thinking, by product and host

Turning off thinking makes Claude answer with no reasoning first. Two choices determine whether a team can use it: the API product and the hosting platform.

**Product.** The feature belongs to the Messages API (`/v1/messages` with `thinking`), where select models accept a `thinking.type` value that turns thinking off. Managed Agents has no such option. Thinking is always on there, and teams lower effort on the agent's model instead.

**Models on every host.** Six models are listed on all the platforms below: Claude Opus 4.8, Claude Sonnet 5, Claude Haiku 4.5, Claude Opus 5, Claude Haiku 5.5 and Claude Sonnet 5.5. The last three allow it only at `high` effort or lower.

**Models that depend on the host.**

| Host | Claude Opus 4.7 | Claude Opus 4.6, Opus 4.5, Sonnet 4.6 | Total |
| --- | --- | --- | --- |
| Claude API | Listed | Listed | 10 |
| Amazon Bedrock (bedrock-runtime) | Listed | Listed | 10 |
| Claude Platform on AWS | Listed | Listed | 10 |
| Claude Models on Google Cloud (Anthropic managed and Google managed) | Listed | Listed | 10 |
| Microsoft Foundry (hosted on Anthropic) | Listed | Listed | 10 |
| Amazon Bedrock | Listed | Absent | 7 |
| Microsoft Foundry (hosted on Azure) | Absent | Absent | 6 |

**Names that look alike.** Amazon Bedrock and Amazon Bedrock (bedrock-runtime) have separate lists, three models apart. The two Microsoft Foundry options differ by four models. Proposals should state the full platform name next to the model name.